**Finding which field Zoom rejected**

When the Zoom REST API rejects particular request fields, the response names them in an `errors` array. Every entry pairs a `field` with a `message` such as "Invalid field.":

```json
{
  "code": 300,
  "message": "Validation Failed.",
  "errors": [
    {
      "field": "start_time",
      "message": "Invalid field."
    },
    {
      "field": "type",
      "message": "Invalid field."
    }
  ]
}
```

An ordinary error body carries only a numeric `code` and a `message`. The Zoom plugin's common-errors reference, in Anthropic's knowledge-work-plugins repository, calls the longer shape a validation error and the shorter one a standard error.